The base URL without the workspace is the form of base URL that several administrative calls use on Claude Models on Google Cloud (Anthropic managed). It applies to the workspace endpoints, the usage endpoints, the cost endpoints, and the rate limit endpoints. The Activity Feed and the Safety Cases API (beta) are also called through this workspace-free base URL.